**A 400 error after a prompt deployment**

A hotel booking chatbot runs on Claude Opus 5.6 through the Claude API. At noon the team ships a revised system prompt with new instructions about late checkout, and the server applies it to every request. Some guests who were already chatting now hit failures with status 400.

The likely cause is that the system prompt changed partway through those conversations. With Claude Opus 5.6, a mid-conversation edit to the system prompt can fail the prefix check, and the request then returns a 400 error.

The fix has two parts. Use the revised system prompt only for conversations that start after the deployment. For conversations already underway, keep the original system prompt unchanged and add the late-checkout instructions in a new message.